# Code review: a helper that lengthens the cache duration as a chat grows

This Python helper is application logic for a chat service on the Claude Messages API with Claude Opus 5.5. It picks the prompt cache duration, 5 minutes or 1 hour, for each request.

```python
def pick_cache_duration(conversation_tokens):
    if conversation_tokens > 100_000:
        return "1 hour"
    return "5 minutes"
```

**Blocking: the switch happens at an expensive point.** Every conversation starts at 5 minutes and moves up only once it is large. In Anthropic's October 21, 2026 tests on Claude Fable 5.1, Claude Opus 5.5, Claude Sonnet 5.5 and Claude Haiku 5.5 (no tools, adaptive thinking, `high` effort), the first 1-hour request that added a turn to a 5-minute conversation read nothing. It wrote the entire prompt at the 1-hour price, and full reads resumed on the following 1-hour request.

**Cost of that turn.** At just over 100,000 tokens it was $0.80 USD on Claude Opus 5.5, or 40 times the $0.020 USD of a turn that read the cache. Changing models keeps the pattern: $2.01 against $0.026 on Claude Fable 5.1, $0.40 against $0.010 on Claude Sonnet 5.5, and $0.10 against $0.005 on Claude Haiku 5.5 at its long context prices.

**Suggested changes.**

* Decide at the first request whether the conversation needs the 1-hour duration, while the prompt is small.
* If the duration must change later, move downward. In the same tests, a 5-minute request in a conversation cached at 1 hour read everything and wrote only its new turn.
* If an upward switch stays possible, cache the system prompt at 1 hour from the first request. That entry was still read after the switch.